# Operator questions about traffic and outages on a Claude Desktop bootstrap server

A bootstrap server is an organization-hosted HTTPS endpoint that supplies Claude Desktop with each user's managed configuration. These answers are for the team that keeps it running.

**How does a managed device know where to connect?**
The mobile device management (MDM) administrator deploys a profile containing `bootstrapUrl`. Organizations with a separate identity provider include `bootstrapOidc` in the same profile.

**How often does each app call the server?**
It fetches at launch and then re-checks in the background at the interval set by `configRecheckIntervalMinutes`. The default is 10 minutes, the shortest allowed value is 2 and the longest is 30. At the default, a running app re-checks about six times per hour.

**Is every re-check a full response?**
No. Re-checks are conditional requests, and an unchanged configuration costs the server only a `304`.

**How long does a fetched configuration stay cached?**
Until the `expiresAt` that the server returns, or 1 hour by default. The cache is kept in memory.

**What does a user see when launching the app while the server is unreachable?**
If the fetch fails and the current session holds no cached response, Claude Desktop opens in a degraded state: no inference provider is configured, and the user is prompted to sign in. A device that can use its own inference connection is the exception to this.

**Can the degraded state appear while the server is healthy?**
Yes. A user who has not yet signed in gets the same degraded start and sign-in prompt, with the same exception for devices able to use their own inference connection.